Three "your brochure is ready" emails reached one customer of a tourism-copywriting service for a single job. The agent's work is evaluated in repeated passes, and the developer had connected the email to the notice that an evaluation finished.

That notice is `session.outcome_evaluation_ended`, a webhook in Claude Managed Agents (beta on the Claude API and Claude Platform on AWS, header `managed-agents-2026-04-01`). Its scope is one iteration: it signals that outcome evaluation for a single iteration has completed. A session that is evaluated over three iterations therefore gives three occasions for the event, and receiving it does not say that the whole job is over.

It suits a per-iteration display, such as a line reading "evaluation pass 2 complete." The delivery contains only the event `type` and `id`, so the service fetches the object with a `GET` call before deciding what to tell the customer.